Approval for Enterprise Frontier Safeguards (EFS), which is in beta, reaches beyond the vendor whose link started the application. It covers the Claude requests that a company sends through that software vendor's product, where EFS applies if the vendor supports it, and it also covers the requests that the company sends to Anthropic itself. The two routes are set up differently. For its own requests, the company follows the Finish setup steps on the main apply page, Apply for Enterprise Frontier Safeguards.